**Q: Anthropic's computer use demo runs in a container, so I figure it's fine to log it into my important accounts and let Claude work there. Right?**

No. The chat panel of the Claude Computer Use Demo, Anthropic's reference implementation for computer use, warns never to give access to sensitive accounts or data. That warning appears even though the demo runs Firefox inside a Docker container. The reference implementation is intended for experimenting with Claude's computer use capabilities in a safe, contained environment, where Claude requests actions like clicks, typing and screenshots and the implementation executes them. Use it to try out those capabilities on web pages and applications, and keep sensitive accounts and data out of it.